To keep costs predictable, a volunteer at an animal rescue wrote a script that polls the spending of a donor-letter assistant and tries to stop the run near five dollars. The script sometimes crashes, leaving nothing watching.

Claude Managed Agents can enforce the limit itself. The optional `budget` field on session creation is a hard dollar cap on that session's spend, shaped `{type: "limit", max_list_cost: {amount, currency}}`. The `amount` is in cents, so `"500"` is $5. In TypeScript, with `currency` holding the currency value:

```ts
const session = await client.beta.sessions.create({
  agent: agent.id,
  environment_id: environmentId,
  budget: { type: "limit", max_list_cost: { amount: "500", currency } },
});
```

Reaching the cap pauses the session in `idle`, with a `stop_reason` giving more information. Timing matters: a budget set at creation can later be changed or removed, but a session started without one can never have one added.